**Which Litigation Legal item fits the task? A decision guide**

The Claude marketplace listing for the Litigation Legal plugin shows `brief-section-drafter`, `chronology`, `claim-chart`, `cold-start-interview`, `customize`, `demand-draft` and a scheduled agent named `docket-watcher`. This guide covers four situations and the item that the listing describes for each.

**You have a completed intake and need a demand letter.** Choose `demand-draft`. Drafting is gated on a checklist covering privilege, FRE 408 (Federal Rule of Evidence 408), waiver and admission. You receive the letter as a .docx file, along with a post-send checklist and an offer to create a matter.

**You need to set out or check the elements of a claim or defense.** Choose `claim-chart`, which can build a new element chart or review an existing one. For patents it handles infringement, invalidity, or review charts. For civil matters it charts any cause of action or defense. Each cell carries a pin cite, meaning a citation to a specific location, and the tool includes gap detection.

**You want new court filings tracked.** That is the job of `docket-watcher`, which runs on a schedule and monitors dockets for matters in the active portfolio. It retrieves new filings, calculates candidate deadlines, and cross-references against each matter's history and deliverables.

**One setting in your litigation practice profile is out of date.** Choose `customize`. It guides you through altering a single thing, such as practice role or side (plaintiff / defense / mixed), with no need to re-run the whole cold-start interview.